# How to set up Claude Tag on day one

Claude Tag puts Claude in your Slack channels with its own accounts in your tools, and it needs a Team or Enterprise plan. Complete these seven steps in order.

1. **Pair the workspace.** Pairing links the whole Slack workspace, so after you launch in step 3, limit Claude Tag to one pilot channel. Anthropic's steps for limiting channels mention "Respond in all channels"; the control to use there is the `Enable Claude Tag in Slack` switch on the Slack page. If the text under it says "Off: Claude stops responding in channels," this method isn't open to you, and blocked channel patterns are how you keep Claude Tag out of specific channels.
2. **Connect GitHub and the other tools.** Create Claude Tag's own account in each tool it will use.
3. **Fund usage and set limits.** Buy usage credits during setup. Organizations that don't see that step set the monthly limit at launch instead. Launch, then open the Usage page and set a limit on the pilot channel, plus the organization spend limit if you didn't set it at launch.
4. **Decide who may use it.** Use the `Who can tag Claude` row on the Claude Tag page.
5. **Bind the pilot channel's access.** Keep elevated credentials on private-channel scopes.
6. **Write the channel's instructions.** Cover tone, scope, what routes to a human, and what never to touch. Set `How Claude participates` to `Only when @-mentioned` if Claude Tag should stay quiet unless tagged.
7. **Run one test task.** Ask Claude Tag to file a ticket or create a draft document in a connected tool, then confirm that the tool's own audit log shows the action under Claude Tag's account.